A marketing associate at a private equity firm is asked to gather the firm's visual identity in one place. All he has is the company website and an old pitch PDF. The Carta Investors plugin for Claude covers this job with its carta-brand-extraction skill. The skill captures a firm's brand, meaning its colors, fonts, logo and imagery, from the firm's website, from a deck or PDF that the firm already has, or from both. It then shows the result as a brand board, which can be produced in HTML, PDF, PPTX or React, and it saves the captured brand to Carta. In the associate's case, both the site and the PDF can serve as inputs, and PPTX is one of the four formats he can pick for the board.